A header mistake in a Claude Tag API call surfaces under one of two statuses, and the status tells you which header to fix. Getting `401` means the caller couldn't be identified: the key was absent or unrecognized, so put an Enterprise Admin API key in `x-api-key`. Getting `404` from every endpoint can mean the request never opted in to the beta, which is done by sending `anthropic-beta: experimental-claude-tag-2026-10-21`. That same blanket `404` also appears when the API isn't enabled for the organization, since only Claude Enterprise organizations can use this beta.